**In a directory result for Claude's memory tool, does the folder itself get a row, or only its contents? A sample would help.**

The viewed directory gets the first row after the header, and each entry follows it. This is the recommended shape for a `view` call on a directory, where `\t` stands for a tab character:

```text
Here're the files and directories up to 2 levels deep in /memories, excluding hidden items and node_modules:
4.0K\t/memories
1.5K\t/memories/customer_service_guidelines.xml
2.0K\t/memories/refund_policies.xml
```

Write sizes in human-readable form, such as `5.5K` or `1.2M`, and descend no more than 2 levels. Omit `node_modules` and hidden items, meaning files whose names begin with `.`.